A school's IT technician gave an agent a tool that returns the bus timetable. The agent requests it, the server approves, and then nothing happens. He had assumed that approval also meant the server would carry out the lookup.

With a Claude Managed Agents custom tool, configured under `tools.custom` in the Anthropic Terraform provider's `anthropic_beta_agent` resource, running the tool is the client's job. The server evaluates the tool's `permission_policy` for each call and puts its decision in `evaluated_permission` on the `agent.custom_tool_use` event. When that decision is allow, the client runs the tool and sends `user.custom_tool_result`.

His program needs two steps for this case: execute the timetable lookup, then send the output in `user.custom_tool_result`. The `user.tool_confirmation` step belongs to the ask decision. The policy for a custom tool defaults to `always_allow`.